Two things are on Theo's list after he takes over his agency's log collector: find the end date of the credential that pulls Claude for Government admin events, and look up its value again, since his predecessor left no copy outside the old server.

Neither lookup is possible with a Claude for Government Compliance API key. Keys for this read-only audit event feed never expire, so there is no end date to track, and each key is shown only once. This holds for both kinds: the organization-level key, created in the organization admin portal, and the tenant-level key, created in the tenant admin portal.

Both kinds are rotated and revoked the same way, each on the page where it was created. An organization key is therefore handled in the organization admin portal, while a tenant key is handled in the tenant admin portal, which only tenant administrators can open.